A hobbyist wrote a weather tool as a Model Context Protocol (MCP) server. It returns a readable summary and a structured version of the same data. Tested against two different clients, the result is handled differently in each, and he assumes he made a mistake.

He may have run into a known rough spot. MCP's tool calling request, `tools/call`, allows a result to carry both `content` and `structuredContent` at once. The MCP roadmap of 2026-11-16 says this has confused server authors and client authors alike and led to diverging implementations.

Returning both fields is permitted, so that choice alone isn't an error. Under the "Improved Primitives" priority area, the maintainers want to improve the shape of `tools/call` so that its semantics are more consistent. That is a plan reflecting current thinking, and it may change or be deferred.